**`access_token`, `token_type`, `expires_in` and `scope` after a Claude sign-in**

`access_token` is one of four basic fields that the token endpoint returns to an app using signing in with Claude, a Beta Service whose behavior can change during the beta. It holds a token that expires after 1 hour. Beside it, `token_type` is `Bearer`, `expires_in` is `3600`, and `scope` lists the scopes that were granted. The sign-in flow itself has no use for the access token, since the person's details travel in the ID token.